**Test connection** is the Inference hooks check that an administrator runs after setting the URL of an AI security server, the HTTPS service that returns allow or deny verdicts. Its result reports the verdict the server returned. The check never sends a file frame, the request with `type` `"file"` that concerns an upload, so the server's upload handling stays untouched by it. Inference hooks are for Claude Enterprise organizations only, and file checks, the feature behind file frames, are in beta.